Every few weeks, Gabriel looks up the newest Claude release number and types it into his build script by hand. He maintains the runner image for his startup's Claude Code self-hosted environment (public beta on Team and Enterprise plans), and its Dockerfile takes a `CLAUDE_CODE_VERSION` build argument.

The build command can look up the number itself:

```bash
docker build \
  --build-arg CLAUDE_CODE_VERSION="$(curl -fsSL https://downloads.claude.ai/claude-code-releases/stable)" \
  -t <your-registry>/claude-runner:latest .
```

The `curl` substitution returns the current `stable` release number. Rerunning the same command after a new stable release rebuilds the download layer with the newer binary.

For reproducible builds, Gabriel pins a release by passing its version number directly as `CLAUDE_CODE_VERSION`. When he needs a release newer than the stable channel, such as one that a newly launched model requires, he replaces `stable` with `latest` in the lookup URL.